**`anthropic_beta` in Amazon Bedrock's InvokeModel API**

`anthropic_beta` is the request body array from which the InvokeModel API on Amazon Bedrock reads Claude beta names, the identifiers of experimental features. Each element holds one name:

```json
"anthropic_beta": ["feature1", "feature2"]
```

InvokeModel does not read these names from a header. Claude in Amazon Bedrock, which uses the `bedrock-mantle` endpoints, works differently and takes beta names in the `anthropic-beta` header.